**Tool descriptions in MCP apps must mention the widget**

The build-mcp-app skill, in Anthropic's mcp-server-dev plugin, requires the description of a widget-backed tool to mention its widget, the interactive UI component the tool shows in chat. The skill explains that the tool description is the only thing Claude sees when it decides what to call. Wording such as "Opens an interactive picker" is what makes Claude reach for the tool rather than guess an ID. The skill's own contact-picker scaffold follows the rule:

```typescript
description: "Open an interactive contact picker. User selects one contact.",
```